A conference organizer is assembling a panel on AI in security work and wants a young company whose customers are large institutions rather than other small firms. Vega fits that description. Its Claude customer case study on claude.com lists it as a startup in the cybersecurity industry, located in North America. The company offers what it calls an agentic cyber defense platform, meaning software in which AI agents detect cyberattacks and then triage, investigate and optimize. Vega sells to enterprises, and the case study names Fortune 200 companies, global banks and leading healthcare providers among them. For the speaker notes, the organizer can copy two more entries from the case study's header: the product listed is the Claude Agent SDK, and the partner listed is AWS.